Porosity has turned up in a casting, and a process engineer checks old reports for that part number. Nothing appears, yet she suspects the trouble lies elsewhere than in this one part.

The `ncr-writeup` skill in Anthropic's Claude for Manufacturing plugin looks wider. It has Claude search prior nonconformance reports (NCRs) and closed corrective and preventive actions (CAPAs) in the plant's quality document library in four ways:

- Same part number, which shows whether this part has done this before.
- Same defect on any part, which finds "a process problem wearing a different part number."
- Same process, operation or cell, which finds a machine or setup that keeps producing the defect.
- Same supplier or material lot, which is the signal that routes into what the plugin calls Chain 5.

Her lookup covered only the first of these, and the other three could still return a match.